**A member in two directory groups lands on a different seat tier**

Priya administers identity for a transportation agency that uses Claude for Government. One analyst belongs to both the "Planning" and "Data Science" groups in the agency directory, and each group is mapped to its own seat tier. The analyst's tier has changed although no admin edited his account.

The likely cause is directory sync (SCIM), which brings directory users and groups into Claude for Government. Release 2026.10.23.2 changed it to use the directory group order when choosing a seat tier. A member in several mapped groups got the tier of the highest group, so some members could change tier.

Priya can place the group whose tier should win above the other. Release 2026.09.29.1 had added **Move up**, **Move down**, **Move to top** and **Move to bottom** to each directory group row in the tenant portal.